There is no special token price list for agent sessions: a developer estimating token spend in Claude Managed Agents uses the ordinary per-model input and output rates that Anthropic publishes for Claude. Cache writes and cache reads are priced with the same prompt caching multipliers that apply outside of sessions. Tokens are only one part of the bill, though, because the time a session spends running is charged on top as session runtime. The exception is Amazon Bedrock, where AWS bills Claude Managed Agents usage and Anthropic's session rates don't apply.